Logs that show a Claude request going out once, with no entry for the retry on a fallback model, can point to registration order on the Anthropic SDK client. Middleware, the SDK's request and response interceptors, nests in the order registered. When the built-in refusal-fallback middleware resends a declined request (`stop_reason: "refusal"`, sent through `client.beta.messages` in Python), the new request skips everything registered ahead of it. Move the logger to a position after the refusal-fallback middleware and it sees the fallback request too. On streaming requests, a resend may also not have happened at all.